An MDM-deployed plist, an HKLM registry key and a system `managed-settings.json` file are the forms that a device's own managed settings take in Claude Code. An administrator who wants Claude in Chrome to run beside a deployed `managed-mcp.json` has to use one of them, because the Managed-scope key for that purpose counts from nowhere else. User, project and local settings files can't supply it. That key is `allowClaudeInChromeWithManagedMcp` (Claude Code v2.1.282 or later).